**The `peer-send-message` subkind (TypeScript Agent SDK)**

`peer-send-message` is a `subkind` value on a `task-notification` origin in the TypeScript Agent SDK, available with Claude Code v2.1.224 or later. It means another of your sessions sent the message with `send_message`, the server-side tool that cloud sessions use to message each other, and that Anthropic servers verified both sessions belong to the same private group of sessions. It does not cover the cross-session `SendMessage` tool. If the servers didn't verify a `send_message` delivery in that way, the notification has no subkind.

```typescript
origin: { kind: "task-notification", subkind: "peer-send-message" }
```